On her first day, a junior developer named Aisha gets a blank laptop and is told that the team builds Salesforce apps in Claude Code with a plugin. She needs to know what to install and in what order.

The plugin is Salesforce Development, and its Claude marketplace listing gives the setup. First, Aisha installs three prerequisites: the Salesforce CLI, Node.js LTS and Python 3.8+. Next she authorizes her Salesforce org through the CLI:

```
sf org login web
```

After that she installs the plugin and opens a Salesforce DX project in Claude Code. Opening such a project matters because that is where the plugin auto-detects the environment and injects org context. With those steps done, she can try a prompt such as "Deploy my changes to the sandbox and run the tests".